Reading WhatsApp conversations and replying to WhatsApp messages are two things an AI assistant can do through a Claude marketplace plugin, provided a condition is met first. The ability applies when WhatsApp has been enabled for the identity the user holds with that plugin. The plugin is Inkbox, and its listing states both the ability and the condition.